**Reference: the Claude Code Review check run**

Code Review, the managed service in which Claude reviews GitHub pull requests, reports through a check run named **Claude Code Review**.

**Where it is.** In the pull request's **Checks** tab, select **Claude Code Review**.

**What it shows.** One table of findings ordered by severity, with the columns Severity, File:Line and Issue. A finding is listed there even if GitHub rejected its inline comment.

**How it concludes.** The usual conclusion is neutral. After some pushes that keep an earlier review's result, the conclusion is skipped. Either one passes if the repository makes this a required check.

**Titles that mean an earlier result was kept.** An Important finding, mentioned below, is a bug that should be fixed before merging.

| Title after a push | What it means | What to do |
| - | - | - |
| **Code review skipped — no new changes** | The earlier review has no Important finding left open | Nothing, since a new review isn't needed |
| **Code review not repeated — earlier findings still open** | No new review started | Push a fix for an open Important finding, or resolve its thread and push again |

The second title has an exception. If Claude Approvals reopens the thread you resolved, your next push leaves the title unchanged. Push a fix instead, or have someone whose resolve counts resolve the thread, and push once more.

**Overriding a kept result.** Under either title, clicking **Re-run** on the check run or commenting `@claude review` gets a new review.